**We plugged our own authorization service into self-hosted Claude Managed Agents, and some rules block only part of a memory store. What happens to those rules on an older release?**

On 0.18.0 and earlier, your service is never asked about a part. Those releases ask only about a whole resource, such as an entire memory store, so a rule that denies just one part has no matching question to answer. If your rules deny only a part of a resource, change them to deny the whole resource, and do that before you roll back to 0.18.0 or earlier.